**LLMs using tools in a loop**

A large language model that uses tools in a loop is a simple foundation, yet sophisticated AI behaviors can emerge from it. Showing this with the Claude API is the aim of a reference implementation whose README points readers to Anthropic's "building effective agents" engineering article (https://www.anthropic.com/engineering/building-effective-agents). That implementation, written to demonstrate how effective agents are built, is the `agents` project in the GitHub repository anthropics/claude-quickstarts.